**Q: New to the migration kit here. How many questions did the rulebook leave unanswered in the toml run, and were those gaps real?**

Eight, and all were real. In the run1-toml example of Anthropic's code-migration-kit-with-claude-code, Translation A was the rulebook-based TypeScript port of toml 0.10.2's `encoder.py`. It carried SILENCE markers, which flag questions that the rulebook or inventory did not answer.

The difference report confirmed 9 such markers in A, at lines 49, 59, 73, 82, 95, 182, 355, 472 and 505; grep hits at 218 and 293 were cross-references. Those 9 markers encoded 8 distinct unanswered questions, because the ValueError question appeared twice. The report verified all 8 as genuine silences in the rulebook or inventory.